ContactOut, Wiza and Hunter are three published examples of third-party contact-data providers that FullEnrich can query when it enriches a contact. FullEnrich, which offers a plugin in the Claude marketplace for finding B2B contacts and adding work emails and phone numbers, sends its queries to providers one after another, following the selection the customer has set up. The name FullEnrich gives to this sequential process is Waterfall Enrichment.